**Case Study in Routing: A "Clubhouse Alternative" on Zoom**

Suppose a user of the partner-built Zoom plugin from Anthropic's knowledge-work-plugins repository asks for help building a "clubhouse alternative" with an "audio-only room", where people join a named session and the app controls what appears on screen.

Both quoted phrases are triggers of the plugin's `build-zoom-video-sdk-app` skill. So are "twitter spaces", "custom video", "custom video ui", "video sdk", "native video sdk", "build video app", "video session", "video chat", "video call", "video conferencing", "screen sharing" and "virtual background".

The request also falls under the skill's hard routing guardrail. That rule tells Claude that custom real-time video app behavior, such as topic or session join, custom rendering and attach/detach, belongs to the Zoom Video SDK. It further says not to switch to REST meeting endpoints for a Video SDK join flow.

If the user then asks where the Meeting ID or `join_url` goes, the answer is that the Video SDK uses neither. The Meeting SDK join payload fields `meetingNumber` and `passWord` have no place in it either. In a web project built with a bundler such as Vite or Webpack, the join looks like this:

```javascript
import ZoomVideo from '@zoom/videosdk';

const client = ZoomVideo.createClient();
await client.init('en-US', 'Global', { patchJsMedia: true });
await client.join(topic, signature, userName, password);
```

The first argument to `client.join()` is a topic, a string that the developer chooses to identify the session, and the signature is a JWT used for authorization.